PR attribution is the process that the Claude Code analytics dashboard for Claude for Teams and Claude for Enterprise plans uses to identify code written with Claude Code. It runs once contribution metrics, a public beta feature, are enabled. Claude Code examines pull requests (PRs) merged into any branch, takes the lines each PR added, and matches them against Claude Code sessions that edited the same files. Contribution metrics cover repositories hosted on github.com, and they are unavailable to organizations with Zero Data Retention or customer-managed encryption keys.